The manufacturer has not finished its product documents, yet a clinical project manager needs a protocol draft this week. How should the bibliography cite papers that have no final version or date?

Anthropic's clinical-trial-protocol skill, found in the anthropics/healthcare repository, allows for the gap. In Step 4 it tells Claude to include 2-5 intervention documentation references in Section 11. These are the manufacturer's Investigator's Brochure or Instructions for Use (IFU), with version and date, and the device's technical specifications:

```
[Manufacturer]. [Drug/Device Name] Investigator's Brochure/IFU. Version [X]. [Date]. [Mark TBD if needed]
[Manufacturer]. [Device Name] Technical Specifications. [Date]. [Mark TBD if applicable]
```

Both templates permit a TBD mark. The project manager's draft can therefore name the document and show that its details are still pending.